**Exercise with solution: ask Claude about one documentation passage (Anthropic Go SDK)**

*Task.* Your lookup code has returned the sentence "Send the API key in the Authorization header." from a page titled "Authentication" at `https://docs.example.com/auth`. A user has asked "How do I authenticate?". Write one Claude API request to `claude-opus-5-6` that carries the passage as a `search_result` block, which is the block type for text that your application retrieved, and then print what was cited.

*Solution.*

```go
client := anthropic.NewClient()

response, err := client.Messages.New(context.Background(), anthropic.MessageNewParams{
    Model:     "claude-opus-5-6",
    MaxTokens: 16000,
    Messages: []anthropic.MessageParam{
        anthropic.NewUserMessage(
            anthropic.ContentBlockParamUnion{OfSearchResult: &anthropic.SearchResultBlockParam{
                Source:    "https://docs.example.com/auth",
                Title:     "Authentication",
                Content:   []anthropic.TextBlockParam{{Text: "Send the API key in the Authorization header."}},
                Citations: anthropic.CitationsConfigParam{Enabled: anthropic.Bool(true)},
            }},
            anthropic.NewTextBlock("How do I authenticate?"),
        ),
    },
})
if err != nil {
    log.Fatal(err)
}
for _, block := range response.Content {
    if text, ok := block.AsAny().(anthropic.TextBlock); ok {
        fmt.Printf("%s\n%+v\n", text.Text, text.Citations)
    }
}
```

*Commentary.* The URL fills `Source`, the page name fills `Title`, and the sentence becomes the `Text` of the single entry in `Content`. One user message holds both blocks: the passage comes first and the question follows as an ordinary text block.

`anthropic.NewUserMessage` receives the search result through `anthropic.ContentBlockParamUnion`, a union struct whose `OfSearchResult` variant holds a pointer. That pointer explains the `&` in front of `anthropic.SearchResultBlockParam`.

On the response side, the solution reads `Citations` from every `TextBlock`, because the cited text is attached to individual text blocks. Full marks require all three parts: the wrapped pointer, the question in the same message, and the per-block read.